**Artifact reads blocked or prompted on an older Claude Code**

If every read of an artifact (a page published on claude.ai by the Artifact tool) is blocked, or each one triggers a prompt, and the settings contain no `domain:` rule for those hosts, check the Claude Code version. Releases earlier than v2.1.268 applied the plain tool-name rule to these reads: in `deny` it stopped them all, and as an ask rule it asked every time. The rule responsible was the bare `WebFetch` rule, which no longer covers Artifact tool reads.